**Q: Where do I turn on OpenTelemetry monitoring for Cowork? A colleague says she saved the settings earlier, but her open session doesn't seem to be using them.**

On a Team or Enterprise plan, go to **Organization settings > Data and privacy**. Under **Monitoring**, find the item for Cowork, which may be labeled something like **Cowork and Cowork in the cloud**. Fill in the fields for your collector and save.

What your colleague saw is expected. Cowork loads these settings at the moment a session starts, so a session that was already running when the change was saved can hold on to the old configuration. She should start a new Cowork session to pick up the saved settings.